At an accounting firm on Claude Enterprise, many associates ask Claude quick questions in standalone chats rather than in projects. The Owner created a `client_matter` tag, yet associates can't attach it to those conversations.

The cause is a default. A tag is a category for reporting spend, and allowing it on chats and sessions is off until an Owner enables it:

1. Open the tag's Tag settings.
2. Set Chats and sessions to "Optional" to allow the tag, or select "Required" to make users set a value on new chats and sessions. The tag must be set to "Predefined values only," the option where users choose from the owner's list.

"Optional" suits the firm if only some chats are billable, and "Required" suits it if every new one needs a code. Chats in a project use the project's tags instead.